**How to add a range to the IP allowlist with the Python SDK**

The Admin API's IP allowlist endpoints (beta) update an organization's permitted address ranges by replacing the whole list. Adding one range therefore takes a read, a write and a wait. This walkthrough uses Anthropic's Python SDK, which sends the required beta header itself.

**1. Read.** `client.beta.organization.ip_allowlist.retrieve()` calls `GET /v1/organizations/ip_allowlist`. It returns an `ip_allowlist` object that holds `ip_ranges`, `enforcement` (the allowlist's state) and `ip_ranges_version`, a string that identifies this particular list.

**2. Write.** `update()` calls `POST /v1/organizations/ip_allowlist`. Pass every range that the list should hold, together with the version you just read. Neither field is optional.

```python
import anthropic

client = anthropic.Anthropic()

current = client.beta.organization.ip_allowlist.retrieve()

updated = client.beta.organization.ip_allowlist.update(
    ip_ranges=[*current.ip_ranges, "2001:db8::/48"],
    ip_ranges_version=current.ip_ranges_version,
)

print(f"ranges: {', '.join(updated.ip_ranges)}")
print(f"version: {updated.ip_ranges_version}")
```

The write is all-or-nothing: either each change in the request is saved, or none is. On success you get the new list and a new version. Ranges come back sorted as text, so if the list held `198.51.100.0/24` and `203.0.113.0/24`, the printed order is `198.51.100.0/24`, `2001:db8::/48`, `203.0.113.0/24`, even though the IPv6 range was sent last.

**3. Wait and watch.** Allow up to 15 minutes for a change, whether an addition or a removal, to reach your traffic. Some Claude Enterprise connections need longer than that. Monitor your applications for 403 responses, and add any address that you overlooked.